Ben's invoice-extraction service forces Claude Haiku 4.5 to call one particular tool every time, and it tunes the randomness settings for steady output. He now wants the model to reason through messy invoices first, using a fixed token allowance.

That allowance is extended thinking (thinking type `"enabled"` with `budget_tokens`), and it restricts both of his techniques on the Claude API. The `tool_choice` field supports only `auto` and `none` with extended thinking, so a setting that forces a tool call isn't available. The sampling parameters `temperature`, `top_p`, and `top_k` are limited while thinking is on.

To adopt it, Ben sets `tool_choice` to `auto` on requests that need the extraction tool, or to `none` on requests that should use no tools. He also reviews his `temperature`, `top_p`, and `top_k` values before turning thinking on for Claude Haiku 4.5.